The `/claude-api build-eval` workflow of the `claude-api` skill treats the exact shape of an eval as a secondary concern. Whether the eval for a Claude app is a Python script, a CLI or a pytest suite matters much less than two judgments from the app's owner. Looking at the inputs, the owner should recognize the cases they care about. Looking at the grades, the owner should agree that the right thing is being measured.